`.mcp.json` is the Claude Code file that connects external tools over the Model Context Protocol (MCP). It sits at the repository root, exists at project scope only, and is committed to git, so the MCP servers it lists are shared with the team. Personal MCP servers do not go there. They belong in `~/.claude.json`, a global file that is not committed.